When an app on the Claude API needs Claude to be able to reason before it calls a tool, the call shouldn't be forced. Even with adaptive thinking set, so that Claude normally chooses whether to think, a forced call comes first in the response and no thinking accompanies it. The request parameter that forces the call is `tool_choice`. A second limit to plan for is that some Claude models reject forced tool use.